**Q: Total beginner here. What do I need on my machine before trying the Kotlin version of the MCP client tutorial?**

The Kotlin track of the Model Context Protocol (MCP) "Build an MCP client" tutorial lists two requirements: JDK 17 or higher, and an Anthropic API key, since the chatbot client uses Claude as its language model. You also need both `java` and `gradle` installed. Java is available from the official Oracle JDK website. After installing it, confirm that it works by running:

```bash
java --version
```

Check that the version printed is 17 or above. Gradle is the tool you will use to initialize the Kotlin project and to build it, so install it before you create the project.